# Reference card: where the date goes in a Claude model ID

Whether a Claude model ID contains a snapshot date depends first on the model's generation and then on the platform. On the Claude API, the Claude 4.6 generation marks the boundary: older models use `claude-{name}-{major}-{minor}-{YYYYMMDD}`, and models from 4.6 onward use `claude-{name}-{major}[-{minor}]`.

**Models older than the 4.6 generation (example: Claude Haiku 4.5)**

| Platform | Treatment of the date | ID |
|---|---|---|
| Claude API | After a hyphen | `claude-haiku-4-5-20251001` |
| Claude Models on Google Cloud (Anthropic managed) | Same as the Claude API | `claude-haiku-4-5-20251001` |
| Claude Models on Google Cloud (Google managed) | After `@` | `claude-haiku-4-5@20251001` |
| Amazon Bedrock (`bedrock-runtime`) | Included | `anthropic.claude-haiku-4-5-20251001-v1:0` (base ID; add a prefix such as `global.` or `us.` to call it) |
| Amazon Bedrock (`bedrock-mantle`) | Omitted | See the platform's model table |
| Claude Platform on AWS | Omitted | See the platform's model table |
| Microsoft Foundry | Omitted | See the platform's model table |

**Models of the 4.6 generation and later**

The difference between the two Google Cloud offerings disappears for these models. The Anthropic-managed one and the Google-managed one both follow the Claude API format, which has no date.

Square brackets in `claude-{name}-{major}[-{minor}]` mark the minor segment as optional. A major-version release has no such segment:

| Release | Claude API ID |
|---|---|
| Claude Sonnet 5 | `claude-sonnet-5` |
| Claude Opus 5 | `claude-opus-5` |
| Claude Sonnet 4.6 | `claude-sonnet-4-6` |
| Claude Opus 4.6 | `claude-opus-4-6` |
| Claude Opus 4.7 | `claude-opus-4-7` |
| Claude Opus 4.8 | `claude-opus-4-8` |